A Claude Console organization is the developer's prerequisite for building Sign in with Claude, the beta feature that lets people use a Claude account to sign up for or log in to an application. The organization has to be on the first-party Claude API, whose host is `api.anthropic.com`. This is a point to check before starting to build.